Last month Dana, who promotes a local running club's events, changed her X ad interests, keywords and locations all at once. Results shifted, and she cannot tell which change caused it. The `x-ads-audience-review` skill, part of the read-only X Ads - Automations.app plugin on the Claude marketplace, sets out a method for this problem. It tells Claude to define a baseline first and then to test one targeting lever at a time. A baseline is the starting setup that later results are measured against, and a lever is a single targeting setting. For Dana, that means keeping her current audience as the reference, changing only the keywords in one test, and leaving the other settings for separate tests.